What does a developer need from the support organization before building a Claude-based ticket router? One item is material for testing, and the other is a way into the system where tickets are handled today, together with knowledge of how it works. Stated as prerequisites for ticket routing with Claude, these are a sample set of historical support tickets, and access to and familiarity with the existing support ticketing system.